After several videos from a MegaScenes library are joined into one MP4, the finished file goes back into that library and comes with a download link. This is how the Video Merger plugin in the Claude marketplace handles its output. A user who merges three library videos with it ends up with the new MP4 stored in their MegaScenes library, plus a link for downloading it.